**Two signs of an N+1 query regression**

An N+1 query regression, where a single batched query has become one query per item, can be recognised by two signs together: an identical SQL line recurs many times under one request id, and the recurrence starts at the timestamp of a deploy. In one fictional cart latency incident dated 2026-02-11, the recurring line was:

```sql
SELECT ... WHERE cart_id = ?
```

Each request id showed it 10 to 20 times from the deploy onward. The incident is INC-2101, a mock record included in Anthropic's "Ship Your First Managed Agent" workshop.